The beta name `inline-tools-2026-09-15` covers defining a tool inside a message of a Claude conversation. Documentation for it lists four platforms: the Claude API, Claude Platform on AWS, Claude Models on Google Cloud (Anthropic managed) and Microsoft Foundry. A related beta, `mid-conversation-tool-changes-2026-07-01`, handles by-reference tool changes and is documented more widely. It covers those same four platforms and adds Claude in Amazon Bedrock (`bedrock-mantle`) and Google Cloud Vertex AI, neither of which is listed for in-message definitions.